# Questions and Answers: Starting a News-Backed Analyst Chatbot on Claude

**I want a chatbot that answers from tech news. Is there a Claude example to start from?**

Yes. Richmond Alake's Claude Cookbook notebook "How to build a RAG system using Claude and MongoDB", published March 6, 2024, implements one in Python. The chatbot is prompted into the role of a venture capital tech analyst, and a collection of tech news articles serves as its knowledge source. It is a naive RAG system, where RAG means retrieval-augmented generation: answers are based on retrieved context.

**What do I install first?**

A single notebook command covers it:

```python
%pip install pymongo datasets pandas anthropic voyageai
```

**Why is `voyageai` on that line when the chatbot runs on Claude?**

The notebook creates its embeddings with a VoyageAI embedding model. The `voyageai` package is the official Python client library for VoyageAI's suite of embedding models.

**How do the articles get into the notebook?**

The tutorial defines a function named `download_and_combine_parquet_files(parquet_file_urls, hf_token)` and calls it this way:

```python
parquet_files = [
    "https://huggingface.co/api/datasets/AIatMongoDB/tech-news-embeddings/parquet/default/train/0000.parquet",
]
combined_df = download_and_combine_parquet_files(parquet_files, hf_token)
```

**What do the two parameters hold?**

The first, `parquet_file_urls`, takes a list of URLs as strings. Each URL leads to a Parquet file containing part of the tech-news-embeddings dataset. The second, `hf_token`, is a string with a Hugging Face authorization token.

**Where do I get that token?**

Access tokens can be created or copied from the Hugging Face platform.